**Core chat features of Claude Enterprise under the BAA**

Chat, Voice, Web search and Research are core chat features of Claude Enterprise that are eligible under Anthropic's Business Associate Agreement (BAA). File creation & code execution is eligible as well, with an exception: network access and external sites are excluded. Eligibility becomes coverage only after the Primary Owner activates HIPAA compliance in the organization settings under "Data and privacy" and accepts the BAA, since standard Claude Enterprise plans do not include BAA coverage without that action.